**Counting tokens before resuming a paused turn**

*Before I resume a paused Claude turn I'd like to know how big the request is. If I pass the resumption token to token counting, does that use it up? And does the half-finished block get counted?*

You can check without losing anything. Claude's token counting endpoint accepts the `resumption` parameter from Resumable Messages, the beta feature that uses the `resumption-2026-10-08` header. The number it returns includes the incomplete block, so the unfinished output is reflected in the count.

Counting doesn't spend the resumption token. It remains usable afterward, so you can count first and then send that same token in the request that actually resumes the turn.